**Singleton versus distributed: two designs for Anthropic's test selection service**

Anthropic's test selection (test impact analysis) service is deterministic and determines which tests run on each change, drawing on past performance and package relevance. In both designs below, two deterministic components must stay in sync: a "listener" that records the results of every continuous integration (CI) run, and a "selector" that reads the result history to decide which tests run on which opened pull requests. Sachin Malhotra described both designs in an article dated September 14, 2026.

| | Original (v0) | Redesign |
|---|---|---|
| Shape | One process | Stateless listener workers, an in-memory data store and a small consumer process |
| Applying results | A single writer kept a running history per test | Any worker takes any result and appends it to a journal in the store |
| Horizontal scaling | The design prevented sharding | Scalable, since workers hold nothing in memory |
| Running cost | Lower | Higher |
| Memory profiling | Harder | Much easier |

The single-writer requirement was the reason v0 ran as a singleton, a lone instance. The redesign, made on Claude's advice, moved much of that instance's in-memory processing into the data store. Workers append each result and move on, the separate consumer rolls the journal up into per-test history every few seconds, and the selector looks up the relevant history quickly.

Malhotra accepted the higher running cost in exchange for a system much easier to scale and profile. One engineer completed the project in three weeks, and Malhotra estimated that a year earlier it would have been closer to a quarter.